**Truncated or hidden tool arguments in Claude Code telemetry**

Tool arguments exported by Claude Code can arrive shortened: anything longer than 512 characters is cut, as are deeply nested structures and large collections, and the total stays near 4 K characters. The placeholder `<N chars; not recorded>` has another cause. From v2.1.332, it replaces the `message` argument of `SendUserMessage` and Cowork's `mcp__cowork__send_user_message` while response text logging is off. That logging follows `OTEL_LOG_ASSISTANT_RESPONSES`, or `OTEL_LOG_USER_PROMPTS` when the former is unset. The arguments, including those of MCP tools, are in the `tool_input` attribute of `claude_code.tool_result`, which needs `OTEL_LOG_TOOL_DETAILS=1`.